**I've run a few enterprise software rollouts, and now I'm planning an AI agent project. What usually holds these up? I want to know where to expect delays.**

Anthropic's piece "Don't let infrastructure slow down your agent build" points away from the agent itself. It says enterprise agent projects are rarely delayed because the agent is too hard to build. More often, according to Anthropic, they are blocked on three things: data, access, and infrastructure. On that account, those three areas are the likelier places for your project to stall. The piece appears under Agents on the Claude Resources page at claude.com/resources.